Priya is an analytics engineer at a furniture retailer. Her mornings are split across three windows: one for looking through warehouse tables, one for writing pipeline code, and one for checking on scheduled jobs. She wants to know whether one tool can cover all three from the place where she writes code.

The Data Engineering plugin, listed in the Claude plugin marketplace at claude.com/marketplace/plugins/data-engineering, is built around those three activities. It brings warehouse exploration, pipeline authoring and Apache Airflow management directly into a coding workflow. Airflow is where her pipelines run, defined as DAGs, so the plugin reaches both the data she studies and the jobs that move it. Priya works with it by asking questions and giving commands, for example "Profile the customers table and check freshness" or "Why did my ETL pipeline fail last night?"